# Troubleshooting: a variable has no effect in a Claude Code cloud session

**Symptom.** You saved an environment variable on a Claude Code cloud environment, the configuration that cloud sessions run in, but a command that Claude runs sees an old value or nothing, or the setting changes no behavior.

**Cause 1: the session began before the change.** In an Anthropic-hosted environment, an existing session keeps the values it last read after a variable is edited, added, or removed. It stays that way until one of these events:

* The VM is restored, because you sent a message after it paused while idle.
* The VM is rebuilt, because you reopened the session after the paused VM was reclaimed.

*Fix:* start a new session, or ask Claude to set the value on the command it runs:

```text
LOG_LEVEL=trace npm test
```

**Cause 2: the variable is an exception.** Most of an environment's values become ordinary environment variables that Claude's commands can read, but not all. `OTEL_*` variables are kept by Claude Code for its own telemetry export. Model provider credentials, with `ANTHROPIC_API_KEY` as one example, are kept from commands when the environment is Anthropic-hosted. A command that can't read one of these is seeing the intended behavior.

**Cause 3: the session sets the variable itself.** A cloud session sets some variables on its own when it starts. For `CLAUDE_AUTOCOMPACT_PCT_OVERRIDE`, the session's value overrides the one in the environment's list, so adding that key to the environment does nothing.